**Resumable Messages: what enabling it changes**

Resumable Messages is a Claude Platform beta, identified by the beta header `resumption-2026-10-08`. A request that enables it can pause, and that holds for streaming and non-streaming requests alike. Every response then includes `stop_details`. Because the feature is in beta, it is provided under the customer's agreement with Anthropic, for example the Commercial Terms of Service, together with the Beta Services section of the Service Specific Terms.